A code-review bot wraps every Claude call in a loop that tries five more times. For customers who pay for their own usage, the `402` and `403` refusals come back unchanged each time, except for one customer who had signed up seconds earlier.

In linked billing (Claude Platform OAuth, in beta), repeating the same request after a `402` or `403` doesn't help while the cause lasts. The bot should stop looping and find the cause.

The exception is a new connection, the record tying a customer's Claude organization to one of the app's user profiles. It usually works immediately but can take about 10 seconds after the code exchange. If a connection that new gets `user_profile_billing_not_authorized`, the bot waits until about 10 seconds have passed since the exchange, then sends the request once more.